Planting season brings a surge of questions to a crop-advisory chat service. Its platform team wants to know how close last season's Claude traffic came to the ceilings. The team also suspects that someone changed a regional workspace's ceiling by hand, and it is tired of making such changes by clicking.

The Rate Limits API, part of the Claude Platform Admin API, supports all three needs. To review headroom, pull past usage from the Usage and Cost Analytics API and compare it with the configured limits that the Rate Limits API returns. To audit, read each workspace's overrides, which are limit values stored on the workspace itself, and verify that they match what the provisioning automation expects. To manage limits, let that same automation set and clear each workspace's limits from code instead of editing them in the Claude Console.